You can leave the code execution tool out of `tools` and still have web search results filtered by code on the Claude API. The API sets up the required code execution for the request on its own when dynamic filtering, the feature that trims results before they reach the context window, is running. Searches are launched from within that code execution. The setting behind this behavior is the web search tool's `allowed_callers` field, which on `web_search_20260209` and newer versions starts out as `["code_execution_20260120"]`.